**Decision guide: picking a Claude API credential by where the code runs**

Every request to the Claude API carries a credential that identifies the caller. For accounts and organizations in the Claude Console, the place where the code runs decides most of the choice.

**Does the code run in CI, on a server, or in a cluster?** Check whether the host has an identity provider, meaning a service that hands the workload a signed token stating what the workload is. Many platforms call these OIDC tokens, and GitHub Actions, AWS, Google Cloud, and Kubernetes all issue them. When such a token is available, Workload Identity Federation (WIF) fits, and the code calls the Claude API with short-lived tokens.

**Does the host issue no such token?** WIF depends on that token, so the right credential here is a Developer API key. An API key is a secret that you create and send with each request. The Developer kind works with the APIs that call Claude, such as Messages, Files, and Managed Agents. The other kind, the Admin API key, belongs to the APIs that manage and report on an organization, such as the Admin API and the Compliance API.

**Is the code an iOS or macOS app?** Use App Attest. After you register the app, it can call Claude straight from the device.

**Does the code run in a user's browser?** Move the call to your own back end. Anyone who uses a webpage can read a credential placed in that page's code. In the usual layout, the front end calls your back end, and the back end holds the credential and calls the Claude API.